# Symptom lookup: Docker Compose problems after moving to 0.20.0

Use these entries when a Docker Compose deployment of self-hosted Claude Managed Agents misbehaves after an upgrade from 0.15.0 or earlier.

### The new stack can't find files that you supplied

*Applies to:* upgrades from 0.15.0 or earlier, with your own Compose files or mounted files.
*Cause:* they still use the earlier Compose paths.
*Fix:* update those paths.

### A script, import, or alert refers to `cma-onprem`

*Applies to:* upgrades from 0.15.0 or earlier.
*Cause:* later releases renamed `cma-onprem` to `cma-server`.
*Fix:* update each script, import, and alert that names a command or an SDK helper package.

### Clients on other machines can't connect to port 8400

*Applies to:* upgrades from 0.14.0 or earlier.
*Cause:* the port now listens only on `127.0.0.1`.
*Fix:* place a TLS proxy on the Docker host to serve remote clients.

### The server is up, but stored credentials don't work

*Applies to:* upgrades from 0.14.0 or earlier where the old deployment had no encryption key.
*Cause:* setting `CMA_STORE__CREDENTIALS_ENCRYPTION_KEY`, one of the database settings, lets the server start, but credentials stored earlier remain unusable until one more step runs.
*Fix:* run this command after the upgrade.

```bash
cma-server reseal
```

The first two entries apply to 0.14.0 and earlier releases as well, so an operator coming from 0.14.0 should check all four.